**Q: I always assumed the gain from moving to something like Java or Python was just a nicer language to write in. Is that all there is to it?**

No. Anthropic's Code Modernization Playbook says the ecosystem advantages of modern technology stacks extend far beyond the core language or framework. Rich libraries, comprehensive tooling and active communities speed up development and reduce the need to build custom solutions for common problems.

It gives two examples. Organizations moving from C to Java gain access to thousands of open-source libraries. Those moving from proprietary systems to Python unlock data science and machine learning capabilities, which the playbook says can transform business operations.